Key `1dff5fe4` is the current signing key for checkpoints of the Access Transparency log, a beta feature of the Compliance API. Its algorithm is `ecdsa_p256_sha256`, and it has been signing since 2026-08-17. The value `1dff5fe4` is the key hash, the 4-byte selector that matches a key to a checkpoint's signature line. The full SHA-256 fingerprint that Anthropic publishes is:

```text
1dff5fe420d49743fe444a04fc17f818eea856699dec2ebbc24df15602c74a58
```